**Q: If every element in the chart is mapped, will it tell me the product infringes?**

It won't. The `/claim-chart` skill in Anthropic's claude-for-legal `litigation-legal` plugin is categorical about this: "It does not conclude. Not infringement, not non-infringement, not liability, not non-liability. Ever." The limit covers both of its modes, patent claim charts and civil element charts, and it applies in either direction, so the skill will not clear a product or a party any more than it will find against one. What you get is an element-by-element map with pin-cited cells and a list of gaps or needed evidence. When it is uncertain whether an element is met, the skill has Claude flag the issue and leave the decision to the attorney.